**Opening access to the Sigstore host, or switching machines**

Allowing traffic to `tuf-repo-cdn.sigstore.dev` is one remedy when cosign can't finish checking an MCP tunnel chart or image for Claude Enterprise. If that connection can't be opened, repeat the check on a different machine instead. Don't deploy the artifact in the meantime, since a release that fails verification must not be installed or run. The cosign message that calls for these remedies is `tuf refresh failed`.